A developer at an architecture firm builds a red-and-green status board for the firm's Claude settings. One tile, about allowed invite domains, never turns either color, and a colleague keeps filing it as a bug.

The tile is behaving correctly. Security posture in claude.ai evaluates controls, which are security settings or practices, and `allowed_invite_domains` is an information-only control. This kind has no recommended value, so nothing exists to compare the setting with. The control is reported and not rated.

In results read through the Compliance API, such a control carries the result Descriptive (`descriptive`), and that holds even when a person has attested to it. The developer can give these tiles a neutral style and leave them out of the board's passed and failed counts.